Eligibility of `/v1/messages/batches`, the endpoint of Claude's Message Batches API, is negative for both zero data retention (ZDR) and HIPAA: the status reads "Not eligible" in each case. The endpoint accepts large sets of Messages requests and processes them asynchronously, keeping request and response data for up to 29 days after batch creation. A workload that requires ZDR, HIPAA eligibility or both is therefore not a fit for batch processing.